**Q: My Zoom Meeting SDK app on Windows times out during authentication. I've checked the JWT three times and it's valid, and no events come through at all. So it must be the network, right?**

Not necessarily. The Windows Meeting SDK skill in the partner-built Zoom plugin lists these as symptoms of a missing Windows message loop: an authentication timeout even with a valid JWT, a meeting join timeout, and no callback events firing. It warns that the failure appears to be a network or auth issue when it is a message loop issue. The SDK delivers its async callbacks through Windows messaging, so an application that never retrieves messages with `PeekMessage()` and dispatches them never runs those callbacks. If your program has no such loop, the skill's fix is to add one.